**Q: New here! I wrote a long task description at the bottom of the `claude agents` screen and then cleared it by accident. Is there any way to get it back without retyping the whole thing?**

Press `Ctrl+Y`. Claude Code v2.1.323 made that shortcut restore cleared text in agent view's input, which is the field at the bottom of the screen where you describe a new task to dispatch as a background session.

The shortcut arrived in that release, so on a Claude Code version older than v2.1.323 you shouldn't count on it. Agent view, the screen that `claude agents` opens for managing background sessions, is in research preview, and its keyboard shortcuts may change as the feature evolves.